# Locating an edit by its text: `str_replace` in Claude's text editor tool

An edit needs an address. In Claude's text editor tool (`str_replace_based_edit_tool`, offered through the Messages API), the `str_replace` command addresses its target by quoting the text to be changed. Its input contains no line number. The four parameters are `command`, which must be `str_replace`; `path`, the file to modify; `old_str`, the text to replace; and `new_str`, the text that takes its place.

A one-character repair shows the pattern. This input adds the colon missing from a Python loop header:

```json
{
  "command": "str_replace",
  "path": "primes.py",
  "old_str": "for num in range(2, limit + 1)",
  "new_str": "for num in range(2, limit + 1):"
}
```

The quotation has to be exact. Whitespace and indentation count as part of the match, so an `old_str` that begins with four spaces does not match a line indented with a tab.

Reading comes before editing in this workflow. Asked to fix a syntax error in `primes.py`, `claude-opus-5-6` begins with a response whose `stop_reason` is `"tool_use"`, made up of a text block and a `tool_use` block with the `view` command, which requests the file's contents. Once the application has returned those contents, the model identifies the error and sends the `str_replace` call.

Two other parameters of the tool work by position. `view_range` selects the start and end lines for `view`, and `insert_line` gives the line after which the `insert` command adds text. An application is not required to prepend line numbers to a `view` result, as in `1: def is_prime(n):`, but those numbers are essential for Claude to use these two parameters successfully.